Developers who want paused server-side tool turns continued without writing resume code can rely on the beta SDK tool runner for the Claude API, given a recent enough release. Python needs `anthropic` 1.1.0 or later, and TypeScript needs `@anthropic-ai/sdk` 0.121.0 or later. On those versions a response with `stop_reason: "pause_turn"` is resumed automatically, and each such resume uses up one iteration of the `max_iterations` limit.